A department manager has a teaching assistant whose contract ended last week, and she believes that he should no longer use the Claude account supplied by the university. Her first idea is to email him and ask him to stop signing in.

Claude for Education gives the university a more direct option. Each university's organization has a designated Primary Owner, who manages users' Claude for Education accounts and all associated data. Primary Owners can remove a user's access to the Claude for Education account if necessary. The manager should take her request to the university's Primary Owner, who has that ability. The same rule matters from the user's side: a person with a Claude for Education account can have that access removed by the Primary Owner.